Before downloading anything for workshop participants, a trainer in Claude Academy's AI Fluency for pK-12 Train the Trainer course has one thing to do: go through the participants' material themselves. That material is the learner workbook, the asset made for the people being trained, and the trainer's own attempt at it comes ahead of saving a copy to distribute.